The quote request form on a catering company's WordPress site asks fourteen questions. The owner, Rashid, thinks people abandon it halfway, but he fears that a shorter form will bring vague requests he cannot price. He needs to decide which questions are essential.

A skill called `wordpress-contact-quote-form-optimizer` takes on both worries. Part of the WordPress Lead Generation & CRO - Automations.app plugin in the Claude marketplace, it optimizes a WordPress contact, demo or quote form for two goals together: completion and lead quality.

According to its description, the skill drafts which fields are required and which are optional. It also drafts the form's placement for Gutenberg, Elementor or shortcodes, and it drafts consent. For Rashid, the split between required and optional fields is the direct answer to his question, and the placement draft can match whichever of the three his site uses.